**Why the write-up shows no measured results**

Measured numbers and the findings based on them do not appear in the example run's README or in its `plan/PLAN.md`, because they were taken out after the run; the `compare.py` command in the README prints them from the recorded logs. The only other change was a rename: the fictional retailer's earlier name became Tamberwick Home everywhere, results, traces and diff included. No part was run again and the rest stands as recorded. These two post-run edits apply to the 2026-10-08 support-desk example run in `anthropics/single-agent-loop-kit`.